**Q: What happens in Claude Science when an analysis outgrows the machine it's installed on?**

Claude Science, Anthropic's agentic research app, dispatches the job to bigger hardware from the same session. It can send work to four kinds of destination belonging to the lab: its own GPU box, an SSH host, a SLURM cluster, or a serverless GPU account.

SLURM is a job scheduler used on computing clusters, and jobs submitted to it carry batch directives. Claude Science auto-detects SLURM and writes those batch directives itself. A researcher working on a laptop who reaches a step that needs a GPU can therefore have that job run on the lab's cluster while staying in the session already in progress.